**Pull request: throttle by rate limit group in the Go gateway**

*What changes.* The gateway in front of the Claude API currently keeps one counter per model name, with ceilings written as constants. This PR removes the constants and loads ceilings from the Rate Limits API, once at startup and again on a timer, because fixed values fall behind whenever Anthropic adjusts our limits.

*Why counters move from models to groups.* Claude model limits are shared. Several model versions sit in one `model_group` and consume a single set of limits, so a counter per model can let combined traffic exceed the pool. On every refresh we rebuild a lookup from each `model_group` entry's `models` field, which holds all model IDs and aliases counting against that group. Entries of other group types have `models` set to `null` and are skipped when building the lookup.

*Counter key.* Counters are keyed on `group.id`, the opaque identifier prefixed with `rlg_`. It never changes and is identical across organizations and workspace overrides, so a counter survives refreshes and matches our internal catalog of groups.

*SDK entry points.* In Go, organization limits are under `client.Organization.RateLimits` and workspace limits under `client.Organization.Workspaces.RateLimits`. C# spells both the same way. For the owners of our other gateways, the Java equivalents are `client.organization().rateLimits()` and `client.organization().workspaces().rateLimits()`, and the Rust ones are `client.organization().rate_limits()` and `client.organization().workspaces().rate_limits()`.

*Deployment note.* These are Admin API endpoints, so the refresher needs Admin API credentials. The default client reads the Admin API key from `ANTHROPIC_API_KEY`.